**Landing directly in a logged-in Claude Console account**

To be taken straight into your Claude Console account from the login email, request the email and open its link on one device. For example, ask for it on your laptop and click the link on that same laptop. The automatic redirect depends on this match between the requesting device and the clicking device. The link in question is the one in the "Secure link to log in to Claude Console" email sent by "Continue with email."